A starter rubric is a first draft of the grading criteria for a `user.define_outcome` event in Claude Managed Agents (beta). It is written from the task description and contains 5-10 concrete criteria that cover the artifact's format, its required content and its quality floor. In generated code, a comment marks it as a starter rubric to tune. The absence of a ready-made rubric is never a reason to leave the outcome out.